**A symlink in `.git` was renamed or disappeared**

Symlinks that show up in a repository's `.git` folder during a Code session don't stay as they are. After every sandboxed shell command, each such link gets a new name, or is deleted when the disk is full or the name is too long. A renamed link can be restored by renaming it back, once no session is using the repository. Claude Desktop v6.6395.0 introduced this on 2026-11-17, and the link to look for is called:

```
.<name>.claude-sandbox-quarantine-<id>
```